The Availability section on a Claude Platform feature page is where you check whether that feature works on Amazon Bedrock's `bedrock-runtime` endpoint. Reach the page by finding the feature in the Features overview. Within the section, the entry for the endpoint that serves the `InvokeModel` and `Converse` APIs is written as Amazon Bedrock (`bedrock-runtime`), so that is the name to scan for.